**QuickDesign can be reached in two ways. What is Claude supposed to do if it can't tell which one I'm using?**

It is supposed to ask you. The QuickDesign skill gives Claude this question for cases where the path is unclear: "Are you running this in Claude Code (with the CLI installed) or in claude.ai (web)?" Your answer determines which surface it calls into. One surface is the CLI path, the `quickdesign` command-line binary installed on your machine. The other is the MCP path, QuickDesign's remote server at `https://app.quickdesign.io/api/mcp`, which exposes `quickdesign_*` tools with no local install. The distinction has practical effects, since the skill describes the MCP path as a strict subset of capabilities and says paid generation is currently CLI-only.